**Q: Python SDK, Claude Messages API. Quick lookup tool, no background work. What do I read, what do I send back?**

Read the `tool_use` blocks in Claude's response; these are its tool calls. Run the tool, then answer each call with a `tool_result` block in a `user` message, with `tool_use_id` identifying the call and `content` carrying the output.

Quick tools are answered right away even inside an async tool loop, where slow tools run in the background. In such a loop, a quick tool that fails should get a `failed` result:

```python
{
    "type": "tool_result",
    "tool_use_id": tool_use_id,
    "content": "list_packages: the repository could not be read.",
    "status": "failed",
}
```

Letting the error end that loop would lose Claude's response and any late results (the outcomes of background calls) that were about to be sent.